A saved agent sometimes fits a task except for one detail: the task needs an extra tool, or a developer is curious how another model handles it. Claude Managed Agents, currently in beta, handles this at session creation without a new version of the agent. The create request sends `agent` as an object that carries the agent's `id` and the settings to change, and that object is identified by `type: "agent_with_overrides"`. Only the session created by that request departs from the saved configuration.